**Ordering documents and question in one prompt**

Hana develops a product helper for a kitchenware retailer. She has retrieved descriptions and a customer's question, and she has to decide how to arrange both in a single prompt.

One arrangement appears in the Claude Cookbook's tutorial on retrieval-augmented generation (RAG) with Pinecone, published February 18, 2024 and written in Python for claude-2.1. The formatted results come first. An instruction follows, telling Claude to answer using what is inside the `<search_results></search_results>` tags, and the customer's question is wrapped in `<question></question>` tags:

```python
def create_answer_prompt(results_list, question):
    return f"""\n\nHuman: {format_results(results_list)} Using the search results provided within the <search_results></search_results> tags, please answer the following question <question>{question}</question>. Do not reference the search results in your answer.\n\nAssistant:"""
```

`format_results` is the tutorial's helper that numbers each description and wraps the set in `<search_results>` tags. The `Human:` and `Assistant:` prompt format was written for claude-2.1.